The technical lead at a small startup has stuck with the same default language model since launch. She suspects something better exists but doesn't know how to check without trusting marketing claims.

Cursor, the AI coding platform, went through this early on, when it used other models by default. Co-founder Michael Truell told Anthropic that a couple of team members went deep on evaluating the models in the market in three ways: offline evals (tests run outside the live product), internal dogfooding (the team using the models in its own work), and A/B tests (comparing alternatives side by side). According to Truell, they came back surprised. Claude Sonnet 3.5 was a big jump, and Cursor moved quickly on it. He called that "the start of a multi-year run of improvements with each model since."